**Q: People on our Claude Enterprise plan use a plugin published by Anthropic, but my export from the Plugins API doesn't have it. Is my pagination broken?**

Probably not, since that omission is by design. The inventory behind `GET /v1/organizations/plugins` doesn't cover plugins that Anthropic publishes. To see how members use those, turn to the Analytics APIs, which report their usage.

Expect a surprise in the other direction too. Your export may contain plugins that none of your pipelines uploaded, because both members and administrators can add plugins directly in claude.ai. A reconciliation script should therefore assume neither that the list holds every plugin people use nor that each entry came from your automation.